Owners, admins, and custom roles that have Analytics access are the people in an eligible Claude Enterprise organization who can ask Claude in a chat about the organization's use of Claude. None of them has the ability automatically, because the feature starts switched off and has to be enabled. These terms apply to the beta of Smart Reports MCP, which Anthropic described in its Claude changelog on Dec 17, 2026.